**Coming from Python, I looked for a `create` method in the Anthropic Go SDK. What's the equivalent?**

Go names it `New`. You call `client.Messages.New(context.TODO(), params)`, where `params` is an `anthropic.MessageNewParams`, and it returns a message and an error:

```go
client := anthropic.NewClient()
hello := anthropic.NewTextBlock("Hello, Claude")
params := anthropic.MessageNewParams{
	Model:     anthropic.ModelClaudeOpus5_6,
	MaxTokens: 1024,
	Messages:  []anthropic.MessageParam{anthropic.NewUserMessage(hello)},
}
message, err := client.Messages.New(context.TODO(), params)
if err != nil {
	log.Fatal(err)
}
fmt.Println(message.Content)
```

Other Anthropic SDKs use some form of "create" to send a Messages API request to Claude. Python and Ruby have `client.messages.create(...)`, and TypeScript has the same call, awaited. C# uses `await client.Messages.Create(...)`, Java uses `client.messages().create(...)`, and PHP uses `$client->messages->create(...)`.